The beta header `experimental-claude-tag-2026-10-21` belongs to the Claude Tag API, the interface for reading and changing Claude Tag Bundles and their attachments to Slack channels and Slack workspaces. The API has beta status. Access is limited by organization type: only Claude Enterprise organizations can use it.